**Checklist for turning Claude Tag off in unapproved Slack channels**

*Approved channels are enabled. How do I shut off the rest?*

Follow these steps once:

1. If Claude Tag read-only mode is on, ask an organization owner to turn it off.
2. Ask the owner to turn off the default, **Enable Claude Tag in Slack**, on the **Slack** page of Claude Tag settings in claude.ai.
3. Have the owner turn on read-only mode, which stops people from enabling Claude by hand.
4. Audit every channel and workspace. Clear `enabled` (`Enabled` in C# and Go) on each workspace and unapproved channel that stores `true`.

Clearing means sending `null`. With the Claude Tag API (beta, Claude Enterprise only) in Python:

```python
client = anthropic.Anthropic()

channel = client.beta.organization.claude_tag.slack_channels.update(
    "slch_011CZkZmRt4vNq8sHbYw2KdX",
    settings={"enabled": None},
)
```